**Design note: how Claude Code combines sandbox write settings from several files**

Claude Code reads settings from user, project, local, and managed files, where managed settings are the ones an organization deploys. This note covers how the two write lists under `sandbox.filesystem` combine when several of those files define them.

**Denials.** `sandbox.filesystem.denyWrite` stops sandboxed commands from writing to the listed paths, including a path nested in a directory that is writable otherwise. The value is an array of path strings using the sandbox path prefixes, it is unset by default, and any settings file can set it. Entries from every settings scope that the session loads are merged. A baseline that keeps sandboxed commands from altering system configuration or installing binaries looks like this in `settings.json`:

```json
{
  "sandbox": {
    "filesystem": {
      "denyWrite": ["/etc", "/usr/local/bin"]
    }
  }
}
```

**Grants.** `sandbox.filesystem.allowWrite` adds writable paths. Claude Code merges its entries across the loaded settings files as well, then adds the paths from `Edit(...)` allow rules that apply to the sandbox. A repository's entries can drop out of that merge when a stricter setting is present. Two examples:

- `permissions.blockReadsOutsideWorkingDirectories` covers sandboxed commands. The repository's `Edit(...)` rule paths are then ignored along with its `allowWrite` entries.
- Managed settings or `--settings` contain certain keys or a read deny, such as a `denyRead` entry.

**Consequence for repository owners.** An `allowWrite` entry committed in `.claude/settings.json` may take effect for one developer and be ignored for another whose session loads one of these stricter settings. Check for them when a write that the repository allows is blocked.